The first customer of a contract-drafting tool approves paying for their own Claude usage, but when the tool's server trades the returned code for tokens, it receives `unauthorized_client`.

In linked billing on Claude Platform OAuth (in beta), this error from the code exchange points to the app's setup in the Claude Console. Three checks apply:

1. The app has an operator service account, an identity the app uses to authenticate billed requests. If none is chosen, `error_description` reads `the client is not registered for this grant`.
2. The app has a default workspace that isn't archived.
3. The operator service account is a member of that workspace. The built-in workspace named **Default** is one possible choice.

When either workspace check fails, `error_description` names the workspace problem. The developer fixes what's missing in the Console and exchanges the same code again.